**How to look up call-flow APIs for phone:master in the Zoom plugin**

1. Open `skills/oauth/references/classic-scopes.md` in the partner-built Zoom plugin of Anthropic's knowledge-work-plugins GitHub repository. The file lists Zoom's classic OAuth scopes, each followed by its associated APIs, and points to developers.zoom.us/docs/integrations/oauth-scopes/ as the page it is drawn from.

2. Go to the Phone heading and find `phone:master`. Its one-line description reads "View and manage all sub accounts' Zoom Phone information".

3. Search by the name of the routing object, because the entries are not grouped by topic. "Auto receptionist" turns up Add an auto receptionist, Update an auto receptionist, Get auto receptionist IVR, Update auto receptionist IVR and Delete a non-primary auto receptionist. Other searches find shared line groups, List call queue members, Update a call queue's policy subsetting, group call pickup objects, call handling settings and directory backup routing rules. Two policy deletions use the abbreviations SLG and CQ: Delete an SLG policy setting and Delete a CQ policy setting.

4. Search "outbound calling exception rule" to see four sets of APIs, one each for the account, site, user and common area levels. Searching "countries" shows the APIs for outbound calling countries and regions, and "caller ID" shows those for customized outbound caller ID phone numbers.

5. Check the administrative objects under the same scope. The list includes phone sites and site settings, phone roles (Duplicate a phone role among them), monitoring groups, common areas and Zoom Rooms under a Zoom Phone license. Directories, private directories, external contacts, setting templates and alert settings also have APIs there.